**Can't separate my variant from baseline**

*The interval on v2 of my Claude app's eval hill-climb is wide enough to overlap baseline. Does collecting more data mean rerunning it as v3?*

No new round directory is needed. Run additional reps (repeat runs of the cases) and append the rows to v2's existing `results.jsonl`. Give the baseline extra reps in its own `results.jsonl` as well, so the comparison remains fair. Then rebuild the report, which recomputes from whatever rows are in the files.

Wait for the runner to exit before rebuilding. A build made while rows are still being appended shows scores from only the cases that have landed so far, and that partial result shouldn't be published.